A 30-minute breakout session in a Zoom web app is expressed as `timerDuration: 1800`, since the value is in seconds. Setting `isTimerEnabled` turns the countdown on and `needCountDown` displays it. Participants may choose for themselves when `isAutoJoinRoom` is false, may go back to the main session when `isBackToMainSessionEnabled` is true, and `waitSeconds` sets the wait before auto-join.

```javascript
options: {
  isAutoJoinRoom: false,
  isBackToMainSessionEnabled: true,
  isTimerEnabled: true,
  timerDuration: 1800,
  needCountDown: true,
  waitSeconds: 60
}
```

All six belong to the `options` object of the Zoom Web SDK method `ZoomMtg.BreakoutRoom.openBreakoutRooms`, as documented in the Breakout Rooms reference of the Zoom plugin for Claude.